**How file routes map to IAM actions on Claude Platform on AWS**

*I'm writing a least-privilege policy for files. Is downloading content a separate permission from reading a file's metadata?*

No, one action covers both. On Claude Platform on AWS, `aws-external-anthropic:GetFile` authorizes `GET /v1/files/{id}` for metadata and `GET /v1/files/{id}/content` for the download. A principal with read-only access can therefore retrieve file bytes, not just list files.

The remaining file routes each have their own action under the same prefix:

- `POST /v1/files` requires `CreateFile`.
- `GET /v1/files` requires `ListFiles`.
- `DELETE /v1/files/{id}` requires `DeleteFile`.

If a role should list files but not download them, grant `ListFiles` and leave out `GetFile`, including any `Get*` wildcard that matches it. CloudTrail treats every file action as a Data event (data-plane operation).